Every time a game studio rewords the guidance it gives Claude, or lets developers reach a new build machine over SSH, its tools administrator schedules the edit for the evening to spare people a restart. The studio configures Claude Desktop 3P through the Enterprise Admin Console, Anthropic's hosted replacement for deploying an MDM profile or running a bootstrap server.

Getting devices onto Claude Desktop 20.24353.0 or later removes much of that scheduling. From that version on, more console changes apply without a relaunch, such as changes to the organization's instructions, to the allowed SSH hosts, and to many managed MCP servers.

The word "many" matters: not every managed MCP server change is covered. For a change that still needs a relaunch, users have 24 hours by default before the app requires a restart.